When you're ready to bring another AI provider's memories into Claude, you need two things on screen: the recommended export prompt and a box for pasting what the other service returns. Both appear in the import flow. With Claude's new memory experience on the web or Claude Desktop, go to **Settings > Your Claude** (in the older Settings layout, **Settings > Memory**) and select "Start import."